While reviewing a pull request in the anthropic-sdk-python repository, a reviewer sees a new library module import the HTTP package under the same name the tests use. The author argues that it works in the tests, so it should be fine. The reviewer asks for a change.

The v1 line of the Anthropic Python SDK is built on `httpx2`. In tests only, the file `tests/_alias_httpx.py` makes `import httpx` resolve to `httpx2`, and it does so in order that `respx` can mock the client. The repository's CLAUDE.md says that everywhere else code writes the real name:

```python
import httpx2
```

Only the vendored files alias it. Vendored code lives in `src/anthropic/_vendor/` and is re-copied from upstream rather than edited.